# Questions about the per-edit check in Claude Code's security-guidance plugin

The security-guidance plugin reviews Claude's code at three layers: after file edits, at the end of turns, and on commits or pushes that Claude makes. These answers cover the first layer.

**Does it consume usage?** No. It compares the new file content against known risky patterns and never calls a model.

**Does it stop an edit from happening?** It runs once the edit has already landed, and the warning goes into Claude's context for the following step.

**What does it look for?** Examples include:

- `eval(`, `new Function`, `os.system` and `child_process.exec`, which execute code dynamically
- `pickle`, for unsafe deserialization
- `dangerouslySetInnerHTML`, `.innerHTML =` and `document.write`, which allow DOM injection
- changes under `.github/workflows/`, since workflow files can grant repository-level permissions

**Why was a second `.innerHTML =` in the same file not flagged?** Warnings are limited to one per pattern, per file, per session, which keeps repeated matches from flooding the conversation. The same string in a different file gets its own warning.

**Will it work in a scratch folder without git?** Yes, this layer works in any directory. The end-of-turn and commit reviews are different: they diff against git state and silently skip when there is no repository.

**Can I flag a risky helper specific to my project?** Add patterns of your own in a `security-patterns.yaml` file. The other two layers accept custom rules as well.

**Can I remove only the `pickle` check?** Built-in checks cannot be dropped one at a time. You can disable an entire layer, and doing so leaves the others running.